A developer making a note-taking app wants a login button that lets people enter with their Claude account. The app's backend already calls Claude through her Google Cloud project, so she plans to register the login there.

The feature she wants is signing in with Claude (beta), and Claude Models on Google Cloud (Anthropic managed), the Anthropic-run Claude API billed through Google Cloud, doesn't support it. To offer that login, she creates her app in an organization on the first-party Claude API.

Three other features are also unavailable on Claude Models on Google Cloud (Anthropic managed), and her design should avoid depending on them there:

* MCP tunnels
* Linked billing (beta)
* Workload authorization grants (beta)

MCP tunnels are distinct from the MCP connector (beta), which this offering does support.